**Base model IDs without a prefix on Amazon Bedrock**

A base model ID, such as `anthropic.claude-opus-5` for Claude Opus 5, fails in most AWS regions when passed to Amazon Bedrock with no prefix. The response is an HTTP 400 error like this:

```text
Invocation of model ID anthropic.claude-opus-5 with on-demand throughput isn’t supported. Retry your request with the ID or ARN of an inference profile that contains this model.
```

Pass an inference profile ID instead, meaning a prefix, a period and the base ID (`us.anthropic.claude-opus-5`), or pass that profile's ARN.